# Walkthrough: One WebSocket Session in the Email Agent Demo

The React client and the backend of the email agent demo (anthropics/claude-agent-sdk-demos, TypeScript) keep custom UI components in sync through five WebSocket message types. Four go from server to client and one goes the other way.

**On connect.** The server sends the initial templates in two messages:

```typescript
{ type: 'ui_state_templates', templates: UIStateTemplate[] }
{ type: 'component_templates', templates: ComponentTemplate[] }
```

**When there is something to draw.** A component instance to render arrives with its session ID:

```typescript
{
  type: 'component_instance',
  instance: ComponentInstance,
  sessionId: string
}
```

**While the component is on screen.** A custom component receives two props. `state` is the current UI state data, meaning the persistent structured data that the component displays. `onAction` triggers an action, which is a backend handler that can update state.

```typescript
interface ComponentProps<T> {
  state: T;
  onAction: (
    actionId: string,
    params: Record<string, any>
  ) => void;
}
```

**When the user interacts.** The client asks the server to run an action with a `component_action` message. Besides the action ID and parameters, it carries the ID of the component instance:

```typescript
{
  type: 'component_action',
  instanceId: string,
  actionId: string,
  params: Record<string, any>
}
```

**After the data changes.** The server announces updated state with the ID of that state and its data:

```typescript
{
  type: 'ui_state_update',
  stateId: string,
  data: any
}
```

Three IDs appear in this exchange and are easy to confuse. `stateId` names a piece of stored data, `instanceId` names a component instance, and `actionId` names the action to run. The `data` field of `ui_state_update` is typed `any` on the wire, whereas the `state` prop takes its type from the generic parameter `T`.